An architecture firm's permit-checklist tool runs each project review as a session in Claude Managed Agents. The product manager wants a trash can from which old reviews can be restored within thirty days.

Neither cleanup call on the platform supports that kind of restore. Both sit in the SDK's beta namespace:

```
client.beta.sessions.archive(sessionId)
client.beta.sessions.delete(sessionId)
```

Archiving makes the session read-only, and it stays that way, because there is no unarchive operation. Deleting removes the session permanently. A trash can with a restore button therefore has to live in the firm's own application, for example as a "hidden" flag in its database while the session itself is left untouched. The tool should make either call only when a user explicitly asks for it, and its confirmation dialog should say that the step cannot be undone.